**My service lets users pick a Claude model at runtime. I'd rather not hardcode which ones handle `status: "running"` tool results. Can I detect it?**

On the Claude API, yes. Running tool results belong to async tools, the Messages API feature that keeps a slow call open while Claude continues, and the Models API reports support for it. Before you send a request, look up the chosen model and read this value:

```
capabilities.async_tools.supported
```

Your code can use it to decide between answering a slow call with a running result and holding out for an ordinary result. This check is for the Claude API. Supported models differ on platforms such as Amazon Bedrock and Microsoft Foundry (hosted on Azure), so support on the Claude API doesn't establish support there.